An escape-room company retires a puzzle room every year, and its hint-writing assistant has accumulated notes about rooms that no longer exist. The developer looks for a platform setting that controls how long such notes are kept.

For the memory tool, that control sits in the company's own application. Memory storage is client-side: Claude requests file operations, the application runs them, and the files under `/memories` end up in whatever storage the developer mapped to that prefix. Retention of the stored memories is therefore the developer's decision, and clearing out a retired room means removing its notes from that store.

The tool's listed status for ZDR (zero data retention) is eligible. That status has a limit attached: restrictions apply to Covered Models, so eligibility should be read together with the model that the assistant uses.